Lucía, a systems administrator at a publishing house, entered a new address for the server that should receive activity records from Claude in Word. Since then the server has received nothing. She assumes the records fell back to Anthropic in the meantime.

That assumption is wrong if the address itself was rejected. The Claude for M365 add-in applies address format rules to a custom OpenTelemetry collector's address. When it refuses the address, it sends no traces or logs at all, neither to that collector nor to Anthropic.

This differs from another case: for a collector set in the Claude admin console, traces and diagnostic logs do take Anthropic's filtered path before the settings load or after a read of them fails. With a refused address there is no such route, so Lucía should check the address against the format rules and correct it.